**Which names stop a Claude Code skill from loading? I wanted to call mine `anthropic-skills:pdf` to group it neatly.**

That name won't load. Outside a plugin, Claude Code refuses a skill folder or a command file whose name is exactly `anthropic-skills` or begins with `anthropic-skills:`, because those names are reserved for synced skills. The rule applies to Markdown command files in `.claude/commands/` as well as to skill folders.

Certain characters also block loading: outside a plugin, a skill folder doesn't load if its name contains a character such as a zero-width space or `<`. Since a zero-width space is invisible, check for one when a normal-looking folder name fails. Separately, `synced` in any capitalization is skipped in the enterprise, personal, and project locations. A plain name like `pdf-tools` avoids all of these.